An HR specialist, Renee, wants her team to keep using the onboarding checklist from a project she created and shared in Claude for Government Web. She has imported the project, pasted in the conversion prompt from the docs page Replace shared projects, and sent it. She wonders what happens now.

This is the process of making a skill, which teaches Claude one task for reuse and stands in for shared projects, since Claude Desktop connected to Claude for Government has none. Claude lists the project's steps, rules, and files, and asks her questions. Renee says what to keep. Her answers should not include passwords or private details.

Claude then writes the skill as a file and suggests test requests for trying it out later. To keep the skill, she selects the **Save** button on the file.